After moving a nightly report from a provisioned Redshift cluster to Serverless, a platform administrator swapped in the workgroup name, left the database user in place, and got an error. The Amazon Redshift Data API reference in Anthropic's redshift plugin (claude-tag-plugins repository) accounts for it. `DbUser` obtains temporary credentials via `GetClusterCredentials` and works only for provisioned clusters, so a `DbUser` sent with a `WorkgroupName` returns `ValidationException`. Passing both `ClusterIdentifier` and `WorkgroupName` in one request returns the same error.

He can drop `DbUser` and rely on IAM, which is how Serverless authenticates, or add `SecretArn`. That field names a Secrets Manager secret holding `{username,password}`, and it works with either target:

```json
{"WorkgroupName": "...", "Database": "dev", "SecretArn": "..."}
```